**Can a second MCP tunnel install also be called `mcp-tunnel`?**

*I'm new to this. A colleague already deployed the Claude Enterprise MCP tunnel stack as `mcp-tunnel`, and the setup commands all use that name. Do I paste them as they are?*

Don't. Reusing the name of an existing install can replace the stack that is running. Leave your colleague's `mcp-tunnel` install alone and choose another name for yours, such as `mcp-tunnel-3`.

From then on, substitute that name for `mcp-tunnel` in every step and command that concerns the new install. This holds during setup and in all later work on it. The substitution is for the new install only, so commands meant for the existing one keep the original name.